**`claude -p "your message" --cloud <session-id>`**

This Claude Code CLI command posts one message to a session that is already running on a self-hosted environment, the feature (public beta on Team and Enterprise plans) that runs cloud sessions on infrastructure your organization operates:

```bash
claude -p "your message" --cloud <session-id>
```

Put the text to send inside the quotes and replace `<session-id>` with the target session's identifier. Each run delivers a single follow-up, and you must be logged in with `claude auth login`.